**Worked example: a Claude Tag Bundle after a repository name is reused**

A Bundle in the Claude Tag API (beta, Claude Enterprise organizations only) grants write access to `acme/api`. On GitHub, the team renames that repository to `acme/api-v1`, and a different repository then takes the name `acme/api`. The administrator wants the Bundle to grant only the newcomer, using Update Bundle Repositories and the write access list, `repositories`.

**First attempt**

```json
{"repositories": ["acme/api"]}
```

The request returns `400` with `repository_renamed`, because the API reads the entry as the former name of the repository that the Bundle holds. In the error, `error.details.current_names` maps `acme/api` to `acme/api-v1`. The usual fix is to swap in the mapped names and resend, but here `["acme/api-v1"]` changes nothing.

**The sequence that works**

```json
{"repositories": ["acme/api", "acme/api-v1"]}
```

Both repositories now have write access. A second request drops the old one:

```json
{"repositories": ["acme/api"]}
```

**Why the same body gives a different result.** A Bundle stores each repository's name as of the last change to the list that holds it, and the stored name affects whether a former name is accepted. The two-entry request changed the list. A request that changes nothing doesn't refresh stored names. Neither does a request that only removes entries, if the organization stores data outside the US or uses, might use, or couldn't be checked for a customer-managed encryption key (CMEK).

**Variations.** A transfer to another connected GitHub organization can also produce `repository_renamed`. Had the `acme` organization itself been renamed, its former `acme/*` entry would return `repository_not_available`. When something else has taken a former name and the API accepts it, the grant can land on a different repository.